**Comparison: four ways to create an email with Email Design & Copy - Automations.app**

Email Design & Copy - Automations.app, a plugin in the Claude marketplace, has several skills that produce new email content. According to its listing, they differ in the kind of message they suit and in what they deliver.

| Skill | Kind of message | What it delivers |
|---|---|---|
| `design-email` | New email templates, newsletters, announcements and similar uses | A complete branded email: subject, preheader, copy, downloadable responsive HTML and plain text |
| `design-lifecycle-email` | Welcome, onboarding, trial activation, abandoned cart, post-purchase and win-back emails | Designed and written responsive HTML in finished form |
| `design-promo-email` | Ecommerce sales, product launches, seasonal campaigns, discounts, restocks or product announcements | Branded HTML with accurate offers, product imagery and clear calls to action |
| `write-email-copy` | Cases such as copy-only work or editorial polish | Subject lines, preheaders, headlines, body copy and calls to action |

A preheader is the preview text shown with an email's subject line, and a call to action is the prompt that asks the reader to do something.

For `design-email`, the inputs are a website URL and, optionally, a brand kit. The cue for `design-lifecycle-email` is that the message depends on a lifecycle stage or a customer event. With `design-promo-email` the subject matter is an offer, a product or a campaign. Unlike the three design skills, `write-email-copy` is described in terms of wording: it writes new text or rewrites existing text in the language and tone of a brand that the user supplies.